**Q: What's the call for editing an existing service account in the Claude API? I tried looking for a PATCH or PUT route.**

The Claude API's Update Service Account endpoint uses POST, and the account's ID goes in the URL:

```
POST /v1/organizations/service_accounts/{service_account_id}
```

The path parameter `service_account_id` is a string that identifies the service account you want to change, for example `svac_01SDCCSbTxrXDpWc1phhtcfK`. A service account is a named non-human identity in your organization. The JSON body carries the changes, and just two fields are editable: `description` and `organization_role`. Authenticate with an OAuth access token that has the `org:admin` scope, because Admin API keys are not accepted on this route.